**Questions and answers: images and labeling in the Roboflow plugin for Claude**

*What does an agent gain by connecting to Roboflow?*
According to the Roboflow listing in the Claude marketplace, a connected AI agent gains Roboflow tools and skills and becomes a "computer vision expert." The listing says that the agent can then manage datasets, train models, run inference and build workflows, and that it can help build a computer vision pipeline with less friction.

*Which tools carry annotation in their names?*
Annotation means attaching labels to data such as images. The Roboflow plugin has four tools in this group. Two names refer to batches: `annotation_batches_get` and `annotation_batches_list`. One refers to jobs: `annotation_jobs_create`. The fourth is `annotations_save`.

*Are there tools for auto-labeling?*
Yes. The plugin includes two, `autolabel_start` and `autolabel_job_get`. Both spell the prefix as one word, `autolabel`, without an underscore or hyphen inside it.

*Which listed tool mentions images directly?*
That tool is `image_upload`. The Roboflow listing names it alongside the agent, annotation, auto-labeling and device tools.

*Does any other tool fall outside those groups?*
One more does: `async_tasks_get`. Like `image_upload`, it appears in the plugin's tool list without sharing a prefix with the agent, annotation, auto-labeling or device tools.

*When do these abilities apply?*
The listing ties them to the connection. Its wording is "Once connected, your agent gains Roboflow tools and skills," so the tools and skills follow from connecting the agent to Roboflow.